**Allow all** is an option in the Claude for Government **Allowed network hosts** setting, the list of hostnames that tools may reach. It adds `*`, which allows every host. There is a side effect on macOS and Linux: Claude Desktop then does not turn on the sandbox for shell commands in Code sessions while **Allowed workspace folders**, the setting for which project folders members can pick, is at its default of **Any folder**.